**I usually have Claude Code open on my laptop and on a second computer, and I keep copying notes from one to the other. Is there any way for the sessions to talk to each other?**

There is. Version 2.1.224 of Claude Code introduced cross-session `SendMessage`, which lets one Claude Code session send a message to another. The two sessions do not have to share a computer, since messaging works between sessions on any of your machines. A companion, `ListAgents`, discovers which sessions can be reached. The feature arrived for macOS and Linux in that release, so your laptop and second computer fit if they run one of those systems.